**Worked Example: Following a Business Term to Its Data with Collibra's MCP Server**

An analyst meets a business term in a report and wants to know which data lies behind it. The analyst's AI assistant is connected to Collibra's MCP server, which is offered as a plugin in the Claude marketplace and links assistants to an enterprise data intelligence platform. The steps below match each need to a capability in the marketplace listing and to the tools whose names correspond to it. The order is illustrative.

1. **Find the term.** The server supports natural-language discovery and search of business glossary terms and data assets, so the analyst can ask in plain words. The tools are `discover_business_glossary` and `discover_data_assets`.

2. **Trace it to physical data.** The listing states that business terms can be traced back to their underlying physical data. The tool list includes `get_business_term_data`, along with `get_measure_data`.

3. **Understand the tables and columns.** Having reached the physical data, the analyst wants to know what it means. The server retrieves semantic context at two levels, with `get_table_semantics` for tables and `get_column_semantics` for columns.

4. **Look in both directions.** The server lets users explore technical lineage upstream and downstream. Four tools carry lineage in their names: `get_lineage_upstream`, `get_lineage_downstream`, `get_lineage_entity` and `get_lineage_transformation`.

Across these four steps the analyst moves from a glossary term to physical data, then to the meaning of its tables and columns, and finally to its lineage.